**Worked example: following a session to its instant swap**

Suppose a story-writing app creates `InstantCompactingChatSession()` with no arguments. This Python class from the Claude Cookbook recipe "Session memory compaction" chats with Claude through the Anthropic Python SDK. With no arguments it takes the demo defaults: `system_message` is "You are a helpful assistant", `context_limit=12000`, `min_tokens_to_init=7500` and `min_tokens_between_updates=2000`. The token counts below are illustrative.

**At 5,000 tokens.** The total is under 7500, so no summary is started and `self.session_memory` stays `None`.

**At 7,800 tokens.** The soft threshold has been crossed, and a background thread creates the first session memory, a summary of the conversation so far. The class holds a lock, created with `self._lock = threading.Lock()`, so that the thread can safely update this shared state.

**At 10,100 tokens.** If the count recorded at the last update was 7,800, then 2,300 tokens are new. That meets the 2000 requirement, so the memory is refreshed in the background.

**At 11,900 tokens, with a new message estimated at 300.** Before adding the message, `chat()` runs this test, in which the `estimate_tokens` helper supplies the estimate:

```python
if self.current_context_window_tokens + estimate_tokens(user_message) >= self.context_limit:
    self.compact()
```

The sum is 12,200, which is at least 12000, so `compact()` runs. It swaps in the memory that was already built, and only then is the user's message appended and sent.

Throughout the run the summary lives in the `self.session_memory` attribute, which is how the demo stores it. A production application would write it to a file such as `session_memory.md`.